**Q: Two of us are splitting an MCP tunnels rollout. I'll handle the Claude Console and my colleague handles infrastructure. Where is the dividing line?**

Your half has four jobs, all done in the Claude Console: create the tunnel, register your CA certificate, retrieve the tunnel token, and attach the upstream MCP servers (the servers in your private network that the tunnel routes to) to an agent. Your colleague's half is the tunnel stack, which runs inside your own network and is deployed with either Helm or Docker Compose. The handoff is lighter with programmatic access, because the stack then fetches the token and registers the CA certificate itself. MCP tunnels on Claude Platform are in research preview, so request access before either of you starts.